`anthropicFamilyTier` and `isFamilyDefault` were added to entries of the managed `inferenceModels` setting on third-party (3P) deployments in Claude Desktop v1.13576.0 on 2026-06-16. An administrator tags each configured model with the Claude tier that it stands in for. Tier shortcuts such as opus and sonnet then resolve to the configured model IDs rather than to canonical names, which the provider may not route.